**A callback arrives with a code but no `iss`**

Stop, and redirect the browser to an error page so that the code isn't left in the address bar. A Sign in with Claude (beta) back end reacts this way to an absent or mismatched `state` too. The host `auth.claude.com` issues the redirect, yet the only acceptable issuer after URL decoding is `https://identity.anthropic.com/users`. Only when both values hold up does the back end look for an error parameter. That gives the fixed sequence of the callback check: `state` first, `iss` second and `error` last.